`EnterPlanMode` and `ExitPlanMode` are the pair of Claude Code tools for planning before implementation. `EnterPlanMode` has Claude design an approach before it starts coding, and that design work takes place in plan mode or in a sidebar. `ExitPlanMode` presents a plan for approval and exits plan mode.